`sessions.update()` has a narrow reach in Claude Managed Agents (beta). It alters `tools` or `mcp_servers` in the middle of a session, and only for that one running session. The agent object, the persisted configuration that the session references, is left untouched. `vault_ids` is outside what the call covers, because that field attaches only at the time the session is created.